**Q: Which SCIM attributes carry department and cost center for Claude smart report filters? We store departments as internal codes, and I assume Claude converts those to readable names.**

The smart reports filter doesn't convert them. On Claude Enterprise, the value you send in the attribute is exactly what appears in the filter. Send a name such as "Finance" rather than a code, unless you want the code shown to whoever creates the report.

Both attributes use the SCIM enterprise extension:

- Department: `urn:ietf:params:scim:schemas:extension:enterprise:2.0:User:department`
- Cost center: `urn:ietf:params:scim:schemas:extension:enterprise:2.0:User:costCenter`

If you send "CC-1234" as the cost center, for instance, "CC-1234" is the option people see when they filter a new report.